**The upload `400` and its `message`**

A `400` from a Plugins API upload (creating a plugin or a version in a Claude Enterprise organization) is the standard refusal for breaking an upload requirement, unless that rule specifies otherwise, as the 200 MB body limit does with `413`. No plugin or version is stored. The response has no `error_code`, so `message` is where the cause is described, and it might cover only some of the problems. Meeting every published rule does not guarantee acceptance, because the server makes additional checks.